The `_meta` field in the params of a `completion/complete` request is a required `RequestMetaObject` in the Model Context Protocol (MCP) schema version 2026-07-28. In the schema's examples it contains three keys: a protocol version of `"2026-07-28"`, client info naming `ExampleClient` at version `1.0.0`, and an empty client capabilities object.

```json
"_meta": {
  "io.modelcontextprotocol/protocolVersion": "2026-07-28",
  "io.modelcontextprotocol/clientInfo": {
    "name": "ExampleClient",
    "version": "1.0.0"
  },
  "io.modelcontextprotocol/clientCapabilities": {}
}
```